An engineer at a conference organizing firm wants proof that Claude can really reach the room booking tool, and wonders whether a script hitting the internal server is the test to run.

A Claude Enterprise MCP tunnel is tested with a real tool call from a member of the organization. The member finds the connector in their connector settings in claude.ai, clicks **Connect** to sign in, and asks Claude to use one of the connector's tools, for example to list free rooms. Within 2 minutes of the call, read the `mcp-proxy` log and look for a `request completed` line with the connector's hostname in `request_host`.

Any connected tunnel client can receive a request, so one call doesn't exercise every install. With several clusters or hosts, read the log on each and repeat the call until each shows a new line, unless the procedure being followed names the install to test.